`sandbox_egress_restricted` is an error code that the Claude API's Delete Workspace Member endpoint can return, with HTTP status 403. The code appears in the response body as the value of `error.details.error_code`. It is not the only possible failure: this beta organization endpoint, which removes a user from a workspace, can also return the general HTTP errors that any Claude API method can produce.